**I've been hunting through `ClientBuilder` for the place to switch on a Claude beta. Am I looking in the wrong spot?**

Yes. In the Anthropic Rust SDK you name a beta on the request itself, with the `add_beta()` method of the params builder. It takes an `AnthropicBeta` value, such as `AnthropicBeta::ContextManagement2025_06_27`:

```rust
let question = BetaMessageParam::user("Hello, Claude");
let params = MessageCreateParams::builder()
    .model(Model::ClaudeOpus5_6)
    .max_tokens(1024)
    .messages([question])
    .add_beta(AnthropicBeta::ContextManagement2025_06_27)
    .build();
let message = client.beta().messages().create(params).await?;
```

Naming the beta is one part of the setup. The call also goes through `client.beta()`, and the request uses the types in `anthropic::types::beta`, which is why the question above is a `BetaMessageParam`. The Rust SDK is in beta too, so minor releases before 1.0 can include breaking changes.